An engineering manager named Denise is reviewing tools for a group that maintains an internal help-desk agent. Her question is about coverage: does a given tool handle only logging, or does it carry the team all the way to a tested fix?

For the MLflow Skills plugin, used from Claude Code, the answer is a set of 11 specialized skills that span the full agent improvement loop. The range begins with adding tracing to code. It continues through systematic evaluation of the agent. It ends with targeted issue fixing that comes with regression tests, which are tests meant to catch a problem if it returns.

Denise can therefore note that one plugin covers the early, middle and late stages of the work, provided the team uses MLflow 3.8+, which the plugin requires.